**Where are the IDs of my seeded events? I've dumped the create response and can't find them.**

They aren't in it. A Claude Managed Agents session create response does not echo the events you passed in `initial_events`, the list of events sent at creation. Those events do have server-assigned IDs and are already persisted when the call returns, so you can read them back by listing the session's events. With the Python SDK:

```python
session = client.beta.sessions.create(
    agent=AGENT_ID,
    environment_id=ENVIRONMENT_ID,
    initial_events=[
        {"type": "user.message", "content": [{"type": "text", "text": "Review the auth module."}]},
    ],
)
events = client.beta.sessions.events.list(session.id)
```

The listing call is needed only when your application uses those IDs.